For a chamfer or other small feature, a tool's nominal diameter is not an allowed input when estimating machine time. Two alternatives are permitted: the effective cutting diameter, or a fixed feed set by the plant. Chamfers are treated this way whether the hours come from Fusion toolpaths (the CAM path) or from per-feature arithmetic (the feature path). The requirement is cited as rule 7.7 in the hours ladder of quote-build, part of the Claude for Manufacturing plugin.